# How to review administrator changes to Claude in Slack channels

Two activity types in the Compliance API feed answer two common questions about Claude in Slack: which public channels the app was asked to join, and how the set of channels a role may configure has changed.

**1. Request both types.** The `activity_types[]` query parameter filters the feed and cannot be combined with `exclude_activity_types[]`.

```http
GET /v1/compliance/activities?activity_types[]=ccr_slack_channel_joined&activity_types[]=ccr_role_channel_assignment_updated
```

**2. Page to the end.** A page can hold fewer than `limit` activities while `has_more` is `true`, so continue until `has_more` is `false`.

**3. Read the joins.** Each `ccr_slack_channel_joined` activity means that Claude's Slack app joined a public Slack channel because an organization administrator requested it. The channel is in `slack_channel_id` (for example "C01ABC..."), and the activity also carries `slack_team_id`.

**4. Read the role changes.** A `ccr_role_channel_assignment_updated` activity appears when an org owner or admin sets or replaces the list of Slack channels that holders of an RBAC (role-based access control) role may configure for Claude in Slack. `role_id` is the tagged ID of the role. Compare `previous_channel_count`, the number of channels assigned before the write, with `channel_count`, the number assigned after it.

**5. Treat the agent list as possibly partial.** The same activity may include `agent_ids`, the channel-silo agents (`cagt_...`) assigned after the write. That array stops at 100 entries. For a role with more assignments than that, the full total is in `channel_count`, which has no such cap.